**Q: What comes back after I successfully add a workspace to a telemetry destination? I need to know what to parse.**

The beta Claude API endpoint `POST /v1/organizations/telemetry_destinations/{destination_id}/workspaces/{workspace_id}` returns a `BetaTelemetryDestinationWorkspace` object. It stands for one workspace on the destination's workspace list. An example 200 response looks like this:

```json
{
  "created_at": "2019-12-27T18:11:19.117Z",
  "telemetry_destination_id": "telemetry_destination_id",
  "type": "telemetry_destination_workspace",
  "workspace_id": "workspace_id"
}
```

The example shows four fields: `created_at`, `telemetry_destination_id`, `type` and `workspace_id`, with `type` set to `"telemetry_destination_workspace"`. If the workspace was on the list before your call, the response is the existing entry.